**`CLAUDE_CODE_MAX_WEB_SEARCHES_PER_SESSION` (Claude Code environment variable)**

`CLAUDE_CODE_MAX_WEB_SEARCHES_PER_SESSION` caps calls to the WebSearch tool in Claude Code, with a default of 200. Once Claude reaches the cap, further WebSearch calls return a notice telling it to continue with the information it already gathered and to say so in its answer. The variable accepts a positive whole number with no upper bound. Anything else is ignored and the default applies, so the cap can be raised but not turned off. It requires Claude Code v2.1.212 or later.

```bash
export CLAUDE_CODE_MAX_WEB_SEARCHES_PER_SESSION="500"
claude
```